**Where Claude for Desktop keeps its MCP server settings**

Connecting Claude for Desktop to a Model Context Protocol (MCP) server means editing one JSON file. On Linux it sits in `~/.config/Claude/`, on macOS in `~/Library/Application Support/Claude/`, and on Windows in `$env:AppData\Claude\`. If the file is absent, create it. The name is the same on all three systems: `claude_desktop_config.json`. Users with VS Code can open it from a terminal.

Linux:

```bash
code ~/.config/Claude/claude_desktop_config.json
```

Windows (PowerShell):

```powershell
code $env:AppData\Claude\claude_desktop_config.json
```